The `create` method on `client.organization.telemetry_destinations` (Anthropic Python SDK) sets up a place for the Claude API to send OpenTelemetry spans. It accepts `endpoint_url`, `headers`, `traces` and `workspaces`, and the object it returns has an `id`. Admin credentials for your platform are required. Once delivered, traces are held outside Anthropic by the service you chose, under its retention and access controls.

```python
client = anthropic.Anthropic()

destination = client.organization.telemetry_destinations.create(
    endpoint_url="https://gateway.example.com/otlp",
    headers={"authorization": "Bearer YOUR_OBSERVABILITY_API_KEY"},
    traces={"content_mode": "metadata_only"},
    workspaces={"type": "all"},
)

print(destination.id)
```